The International Rescue Committee's pilot of Claude Enterprise for health data visualization included feedback surveys, in which every health and measurement respondent reported working more efficiently. Half of those surveyed were saving four or more hours per month. Another 30% were saving two to three hours. These figures are self-reported by the pilot users who responded.